The server Helm chart for self-hosted Claude Managed Agents deploys the image of the release it shipped with, except when your values set `image.tag` or `image.reference`. The archive that you run `helm upgrade` from can therefore determine the version you get. A newer archive can upgrade both the servers and the database, skipping the backup that an upgrade calls for. For a plain settings change, run the command from the installed release's archive.